Bounces at volume hurt a sending domain for months, and the damage extends to the mail a business sends its own customers. That is the reason offered to a business owner for confirming inferred email addresses, meaning ones that have not been verified, before a batch of outreach goes out. The claim and the recommendation appear in the sample batch warning of the outreach-composer skill in Anthropic's Small Business plugin, where 3 of 12 contacts are flagged as inferred.